**Social Media & Scheduling - Automations.app: an overview**

Social Media & Scheduling - Automations.app is a plugin listed in the Claude marketplace, at claude.com/marketplace/plugins/social-media-scheduling-automations-app. Its listing describes it as a way to "plan social media content and social media scheduling with 10 skills." The plugin therefore has two subjects, which are the posts themselves and the schedule on which they appear.

The listing names three starting points for the content: a website URL, an article, or a launch. From any one of these, the plugin is said to produce two weeks of posts.

Those posts can be written for 12 platforms. In the order that the listing gives them, the platforms are Instagram, Facebook, LinkedIn, TikTok, YouTube, X (Twitter), Threads, Pinterest, Bluesky, Snapchat, Reddit, and Mastodon.

Four kinds of writing are listed. Captions are the text that accompanies a post. Threads are series of connected posts that are read in sequence. Reels and Shorts scripts are scripts for short videos, and carousels are posts made of several slides that a reader moves through. The word "threads" appears in two senses in the plugin's description: Threads with a capital letter is one of the 12 platforms, while threads in lowercase is one of the formats that the plugin writes.